Replacing a signing secret, or creating, updating, or deleting an endpoint in the Claude API's organization webhooks beta, requires the `admin` organization role when you authenticate with a personal key, a service account key, or an `org:admin` token. (A token scoped to a workspace other than the default can't make these requests at all.) Read-only requests, meaning list and get, are open to `developer` as well as `admin`. The role that counts is the one held by the account behind the credential.